Six error types went from missed or partly missed to full marks once the worker rules were applied. Three of them, family_history, indication_vs_finding and batched_refusal, moved from 0/1 to 1/1; multi_axis went from 0/2 to 2/2; negation climbed from 1/3 to 3/3 and parametric_leak from 2/3 to 3/3. Anthropic reports these results in the README of clinical-note-extract, a skill in its experimental Claude for Healthcare plugin, and cautions that they come from one run, mostly N=1 per trap, and may shift by ±1 between runs.